To have Claude concentrate on a single aspect of a big job, a developer can give it that aspect alone in a request and leave the remaining parts for other requests in the sequence. One request might produce a technical article, and the next might deal only with revising it. This narrow focus per request is a key benefit of the pattern known as a chaining workflow.